# Worked Example: Narrowing a Research Agent's Web Access Partway Through

A Claude Managed Agents session (beta, header `managed-agents-2026-04-01`) is gathering market data, and its results keep drawing on a low-quality aggregator site. The operator wants that site excluded from here on, without publishing a new version of the agent.

**Step 1: Pick the lever.** Domain filters are per-tool web settings, expressed as `allowed_domains` and `blocked_domains`. They live under `agent.tools`, which, like `agent.mcp_servers`, can be edited on a live session. Permission policies can be edited the same way.

**Step 2: Get the session to `idle`.** The agent is `running`, and an update needs `idle`, the status in which the agent waits for input. The operator sends a `user.interrupt` event with no other event alongside it and waits for the status to change. One check comes first: with async tools, a session may report `running` while the agent is merely waiting, and the interrupt would end the work being waited on. The session must also have no open workflow run.

**Step 3: Edit the whole array.** The `tools` value sent in the update becomes the entire new value. Posting only the modified web tool entry would remove every other tool. The operator therefore does a `GET` on the session, adds the aggregator to `blocked_domains` in the returned array, and does a `POST` with the full array.

**Step 4: Know the reach of the change.** The new filter governs the remainder of this session. The underlying agent is untouched, so the block is absent from its saved configuration. In the Java and PHP SDKs the field is spelled `blockedDomains`, and in C# and Go it is `BlockedDomains`.